The value `"tool_use"` in the `stop_reason` field of a Claude API response signals that Claude has determined a tool call is needed. A hand-written agentic loop treats it as the instruction to continue: run the requested tools, send the results, get a new response, and test the field again. Any other value ends the loop. The Python skeleton, with `client`, `tools` and `messages` already defined:

```python
while response.stop_reason == "tool_use":
    # run the tools, append the assistant turn and the results to messages
    response = client.messages.create(
        model="claude-opus-5-6",
        max_tokens=1024,
        tools=tools,
        messages=messages,
    )
```